Consistent thinking blocks bring a caching benefit in the Messages API. When these encrypted records of Claude's reasoning are sent back unchanged, along with the system prompt, tools, and messages that produced them, the API can reuse cached prompts more often. More reuse reduces both costs and response time. This comes in addition to avoiding errors from preserved thinking, the anti-distillation check that verifies a block's context on affected models and accounts.